The two data handling statuses of Claude Managed Agents (beta) both read "Not eligible", yet they differ in whether an exception is attached. HIPAA comes with none listed, and ineligibility extends across all Managed Agents sub-features. Zero data retention (ZDR) comes with exactly one, which applies when Managed Agents is self-hosted and covered by Legacy ZDR.